Step 1 of the month-end-prep skill, in Anthropic's small-business plugin, is titled "Agree on the target month." It tells Claude to ask the user which month to close. If the user does not name one, the default is the prior calendar month. Claude is also told to confirm the month before pulling any data.